**A charge from Anthropic, a question for you**

Someone at a customer sees Claude usage from your app billed to their organization and wants it explained. Although Anthropic bills them, the explanation is yours to give: under Linked billing (beta, Claude Platform OAuth), the app operator supports customers on everything about the app. Make sure that they know how to reach you. Anthropic's part is confined to two pages in the customer's Claude Console, namely the approval page and the Linked platforms page.